Every morning, an operations analyst at a payments startup narrows the transaction view in TRES Finance, a blockchain accounting product, down to the activity he cares about. He wants a quick export of exactly that slice and nothing heavier. The Transaction Ledger report fits, because the TRES Finance Report Catalog calls it the "Lightest and fastest transaction export" and notes that it respects UI filters applied before export.

The order of steps matters: he sets his filters in the interface first and then exports. The report belongs to the Transaction Reports category, its API type is `BASIC_RAW_TRANSACTIONS`, and the Excel file has a single tab named raw_data. If he later needs cost basis, the catalog points to Realized Gains & Losses, which adds it.